Before every call, a volunteer facilitator in the Model Context Protocol (MCP) community pastes the agenda into a chat, emails a hand-kept list of addresses and reminds people of the time one by one. She asks who in the project could turn this routine into something dependable.

Meetings and communication fall within the scope of the MCP Infrastructure Working Group, the group that builds and maintains MCP's shared infrastructure and automation. That area covers Google Workspace accounts, aliases, mailing lists, calendars, scheduling, agendas and notifications. It also covers Discord integrations and MCP bridges for important project events. Her address list corresponds to mailing lists and aliases, her reminders to calendars and notifications. Communications policy itself is out of the group's scope: the Infrastructure Working Group handles the tools rather than setting that policy.